Defined findings and operational signals come out of the review, while customer content does not. The content itself is analyzed in memory for the task at hand and "isn't retained by the review system." That is how Meir Amiel, Salesforce's President and Chief Trust and Infrastructure Officer, described a design he called "machine-only and ephemeral" in a December 18, 2026 interview with Anthropic. He was speaking of the automated review in Claude's Enterprise Frontier Safeguards.